**Interface spec: a "running command" panel for streamed Claude code execution**

This panel shows users what Claude does with the Claude API's code execution tool, which runs Bash commands in Anthropic's sandboxed container. Requests are sent with `"stream": true`. The panel moves through four states, each driven by a stream event.

| State | Trigger | Display |
| --- | --- | --- |
| Opened | `content_block_start` with a `server_tool_use` block named `bash_code_execution` | An empty card keyed by the block's ID, such as `srvtoolu_xyz789` |
| Composing | `content_block_delta` events of type `input_json_delta` | The input accumulated from `partial_json`, such as `{"command": "python analyze.py"}` |
| Running | A pause while the command runs | A spinner |
| Finished | `content_block_start` at the next index with a `bash_code_execution_tool_result` block | `stdout`, `stderr`, `return_code` and `content` |

**Matching.** The result block's `tool_use_id` equals the ID of the `server_tool_use` block, and the panel uses it to find the right card.

**No live output.** Input and results travel differently. The command text arrives in increments, but the result block arrives whole in one `content_block_start` event. The card therefore cannot scroll `stdout` line by line while the command runs. It fills in all at once.

**Cards that stay open.** A response can end with a code execution call that has no result. This happens when Claude calls one of our own client tools alongside code execution. The API returns the call, and the result comes in a later response, after we send back the `tool_result` blocks for our client tools. The panel must not mark such a card as failed. It keeps the card pending across responses and closes it when a result with the matching `tool_use_id` appears.